# Questions from an operator of a generic Kubernetes cluster

These answers apply to self-hosted Claude Managed Agents installed with `platform: generic`, the setting for clusters other than GKE, EKS and AKS.

**Which runtime do sandbox pods use?** You supply a RuntimeClass for gVisor or another sandboxed runtime and enter its name in `runtimeClass.name` in `cma-values.yaml`.

**My nodes support neither gVisor nor Kata. Can I still run sandboxes?** Yes, under `runc`, an option that EKS and AKS clusters have too. The cost is isolation, since each sandbox then shares the node's kernel.

**I deleted a session without archiving it. How can I tell whether its volume is still there?** The dispatcher, which gives sessions their sandboxes, logs suspected cases every 5 minutes, with the ID after `session_id`:

```bash
kubectl -n cma logs deployment/cma-dispatcher --since=6m \
  | grep "could not check the claim's session" | grep "403 Forbidden"
```

If the session is missing, try once more 5 minutes later. Should it still be missing, look for the owning object, which outside GKE is under `sandboxclaims` in place of `sandboxes`. No results means no volume.

```bash
kubectl -n cma get sandboxclaims -l anthropic.com/session-id=<session-id>
```

**It is listed. May I delete the claim now?** Ask the server first, with its port forwarded and `ANTHROPIC_API_KEY` set:

```bash
ant --base-url http://127.0.0.1:8400 beta:sessions retrieve --session-id <session-id>
```

A printed session hasn't been deleted, so leave its claim alone. The go-ahead is `404 Not Found` together with `Session not found`. After that answer, run the following, which takes the files with it unless the storage class's reclaim policy is `Retain`:

```bash
kubectl -n cma delete sandboxclaims -l anthropic.com/session-id=<session-id>
```